Students using a physics tutoring site used to watch a running digest of the model's reasoning appear while it worked. Since the move to Claude Opus 5.6, that area stays blank for a while and then fills in, and some students reload the page, believing it has frozen.

The site streams with `display: "summarized"`, which returns summaries of the model's thinking. Claude Opus 5.5 streams each summary during the reasoning. Claude Opus 5.6 returns each one after the reasoning ends, while the rest of the response still streams.

The connection isn't silent during the wait: while the model thinks, the API sends an empty `thinking_delta` event about once a second. The site's client should show progress during that period, for example with a working indicator. If the client has an idle timeout, it should reset the timer on any event, including the empty ones.